Claude Opus 5 looks either dearer or far cheaper than Claude Opus 4.8 depending on its effort level, the Claude Platform setting that trades cost for intelligence. On Anthropic's 478-problem SWE-bench Pro coding subset, Opus 5 at its default cost 21% more per solved task than Opus 4.8 at its default. At `low` effort, measured in one run, Opus 5 still outscored Opus 4.8's default on that benchmark, for about 30% of Opus 4.8's cost per solved task.